**An accepted gap in the run1-webshop `STACK.md`**

The Gaps list of the fictional run1-webshop `STACK.md` in anthropics/oncall-kit shows that a gap can be explicitly accepted for the time being at the Interview, which is Phase 2 of the setup run. In the example, no synthetic-checkout probe is connected. As a result the sitrep (situation report) covers real-traffic signals only, and degradation during quiet hours may be detected late. The entry ends with "Accepted for now (Interview, 2026-06-02)."